**Q: I've got a tote bag in lots of sizes and colours, plus custom lettering, and I can't tell what should be an option and what needs its own listing. I assume Variations & Personalization for Etsy only builds things after I've decided all that?**

The plugin helps with the deciding too. Variations & Personalization for Etsy includes a skill called `plan-options`, which plans how to set up product choices on Etsy. It sorts the choices three ways: what should be a variation (an option such as size or colour), what should be personalization (a text, dropdown or photo upload field for the buyer), and what should be a separate listing. The skill is used when a seller has many sizes, colours or custom choices, which describes your tote bag.